Why would earlier reasoning have no effect on a follow-up request that completed normally? With Claude Haiku 5.5, check which account sent the request. The API discards reasoning submitted by an account that neither generated it nor is linked to the account that did. The discarded items are thinking blocks, the reasoning content blocks that Claude Haiku 5.5 returns through the Messages API. They are dropped ahead of the model, and the request goes through anyway. This happens because Claude Haiku 5.5 thinking blocks are usable only in their producing account or a linked one.